Adapting an entire brand website to each visitor during browsing, without stepping outside the brand's policies, is the purpose of a product from the enterprise AI company Netomi. Founder and CEO Puneet Mehta presents the approach as a new category, in which direction comes from the enterprise and the experience forms around the individual customer. The category's name is Agentic Digital Experience, or ADX, and the product Netomi built for it is ADX Studio.